A developer at a museum network is planning Claude's access to an internal collections catalog. Her design depends on a certificate authority (CA) that her team creates, and she worries that bringing one may be offered more narrowly than the connection itself.

In Claude Enterprise, using your own certificates has the same availability as MCP tunnels. She has one thing to check, the availability of MCP tunnels, and the answer also applies to your own certificates. That covers both forms: "your own CA", where the setup component of the tunnel stack (the deployed tunnel software) issues the server certificate, and "your own server certificate", where her team issues it.

Once tunnel availability is confirmed, she can proceed with the design. Her team creates the CA, an Owner or Primary Owner adds it in claude.ai, and the stack gets a connect token.